# Support ticket: which fields must a Rust agent resend on continue requests?

**Customer:** We run an agent in Rust against the Claude Messages API with message threads (beta). Our first request uses `"thread": {"type": "create"}` with `system`, `tools`, `mcp_servers` and `container`. We planned to send nothing but new messages afterwards. Is that right? We also can't find `thread()` in the SDK.

**Support:** The Rust SDK has the `thread` request parameter and no thread helper, so your code builds each continue request.

Your plan is right for `system` and `tools`, which belong on the create request alone. It is wrong for the other two fields. The API does not keep MCP server URLs, MCP tokens or the container `id`, so include `mcp_servers` and `container` on every request that uses them.

**Customer:** Our MCP tokens are short-lived. Won't a new token count as changing `mcp_servers`?

**Support:** It won't. Each server's authorization token is exempt from the fixed-value check and can differ request by request. Everything else in `mcp_servers` has to stay identical for the whole thread, or you will see a 400 `thread_fingerprint_mismatch`.

**Customer:** Last one. We want streaming and a larger output limit only on the final answer.

**Support:** That works within the same thread. A continue body could include:

```json
{
  "model": "claude-opus-5-6",
  "max_tokens": 16000,
  "stream": true,
  "thread": {"type": "continue", "previous_message_id": "<previous response id>"},
  "messages": [{"role": "user", "content": "Write the final report."}]
}
```

Add your `mcp_servers` and `container` to it, and send the `message-threads-2026-08-12` beta header. `max_tokens` and `stream` can change each turn, and so can `stop_sequences`, `metadata`, `service_tier` and other fields that are neither create-only nor fixed. Treat `fallbacks` separately, because it is an edge case.